**Q: An old runbook tells us to allowlist `34.162.46.92` for calls coming from Anthropic. Should our new environment include it?**

Leave it out. That address is one of five outbound IPs that Anthropic has phased out and no longer uses to connect to customer systems:

```text
34.162.46.92/32
34.162.102.82/32
34.162.136.91/32
34.162.142.92/32
34.162.183.95/32
```

Delete any of them that remain in the firewall rules or IP allowlists of your existing environments, and correct the runbook. Anthropic's current outbound IPv4 ranges are `160.79.104.0/21` and `153.61.208.0/20`. You need to allow those two only when a firewall or allowlist restricts connections from Anthropic services such as MCP connectors.